**How to allow file edits from repository settings in a Claude Code self-hosted environment**

*What's the accepted way to pre-approve edits in a committed settings file?*

Scope the rule to the workspace. For Claude Code self-hosted environments, in public beta on Team and Enterprise plans, a repository-committed `.claude/settings.json` could contain:

```json
{
  "permissions": {
    "allow": ["Edit(/**)"]
  }
}
```

The single leading slash is relative to the project root. A bare file-tool rule, meaning `"Edit"`, `"Write"` or `"NotebookEdit"` with no path, is acceptable in the `settings.json` on the runner host but not in a repository. Committed to a repository, it grants writes anywhere on the host, and the runner's write-scope confine guard flags the session.